**I used Claude an hour ago and the hour-by-hour view doesn't show it. Broken?**

Probably not. The hourly view in Settings > Usage, available to members on a usage-based Claude Enterprise seat, can lag: recent usage may need a few hours before it shows up. The view maps when you used Claude during the current week. A comparison of this week against last week is added only if you also used Claude last week, so a missing comparison is normal after a week without activity.

If the hourly view is absent altogether, your organization may have turned off Member analytics, the organization-wide setting that controls whether members see the hourly view and usage breakdowns.